**Is our company policy mod guaranteed to be active in every Claude Code session?**

*We deploy a policy mod through managed settings and list it in `prependPlugins`. I've been telling the team it always runs. True?*

Not quite. A mod is a plugin that runs code inside Claude Code, and installed mods run on a worker thread. If that worker thread crashes three times, Claude Code can unload every mod that isn't built in. Your organization's policy mod is an installed mod, so it can be unloaded along with the users' mods, and the session can carry on without it. The unloaded mods stay off until the user runs `/reload-plugins` or starts a new session. Tell your team that a session without your policy mod is possible.